In a data-migration agent, a developer computed "answer tokens" by subtracting reasoning tokens from total output tokens. On long runs where Claude posted progress updates along the way, the result was larger than the final answer could account for.

The gap comes from how the Claude API counts those updates. Progress updates count toward `usage.output_tokens`, the billed number for the response, at their full length. They aren't part of `usage.output_tokens_details.thinking_tokens`, which covers only the tokens that went to thinking, Claude's reasoning.

Subtracting `thinking_tokens` from `output_tokens` therefore leaves the progress updates in the remainder along with the answer. The developer should label that remainder "non-thinking output" in the dashboard. For cost, `output_tokens` already includes the updates, so nothing needs to be added for them.